Progress toward financial goals such as retirement and education has its own place in a client performance report, next to any plan changes or recommendations, upcoming action items and the date of the next review. These four items are called planning notes in client-report, a skill that the meeting-prep-agent plugin carries in Anthropic's GitHub repository anthropics/financial-services.